Lena works the weekend shift alone, and an executive at a client company has been waiting on an answer. She wants to know which details to include in her request so that the draft fits.

The first step of the /draft-response skill, part of Anthropic's customer-support plugin in anthropics/knowledge-work-plugins, tells Claude to parse the user's input for six things. These are the customer; the situation type (question, issue, escalation, announcement, negotiation, bad news, good news, follow-up); urgency, including how long the customer has been waiting; the channel (email, support ticket, chat or other, with formality adjusted accordingly); the relationship stage (new customer, established, frustrated/escalated); and the stakeholder level (end user, manager, executive, technical, business). Lena can therefore name the company, say the contact is a frustrated executive, and mention the wait and that she is replying by email.